**Keeping MCP Inspector CLI authorization predictable in CI**

A CI pipeline needs authorization to end in one of two ways: tokens that already exist get used, or the job stops at once with a clear error. It can't open a browser, complete interactive OAuth or approve a step-up. The MCP Inspector CLI (`mcp-inspector --cli`) behaves this way when told to rely only on its shared token store: stored tokens are used when present, and their absence produces an immediate `auth_required` failure with no browser launched. The flag that selects this behavior is `--stored-auth-only`.